Clinical Trial Forecast, Anthropic's Claude Science skill, writes its results to `outputs/deliverables/` in the run folder. `forecast_summary.json` holds the probability of success and its Monte Carlo error, which is how much the number moves from simulation noise alone. `forecast_report.md` and its `.html` counterpart hold the report with numbered sources. `forecast_claim_ledger.md` lists each headline claim and its checker's verdict. The `model/` directory holds the model's inputs, the code an agent wrote, its results and the critiques.